The restart step of agent identity issuer setup in self-hosted Claude Managed Agents differs by deployment. Agent identity has the server sign tokens that name each agent. For a Docker Compose stack, go to the directory of the Compose file and run this in place of a restart:

```bash
docker compose up -d
```

Kubernetes deployments follow the procedure for applying a change to the settings file. That same procedure also covers cases where only the settings or key files changed.